Mei is building a Go worker that runs agent jobs on her company's own machines. She passes the environment's ID to every call because it appears in every URL. The code compiles, since all IDs are strings, yet some of those calls want a different ID.

The beta group `client.Beta.Environments.Work` in the Anthropic Go SDK handles an environment's self-hosted work through eight methods, and they split by the string argument after `ctx`. `List`, `Poll` and `Stats` take `environmentID`. `Get`, `Update`, `Ack`, `Heartbeat` and `Stop` take `workID`, the ID of one work item, even though their URL paths also contain {environment_id}.

```go
// pollParams is an anthropic.BetaEnvironmentWorkPollParams
work, err := client.Beta.Environments.Work.Poll(ctx, environmentID, pollParams)

// getParams is an anthropic.BetaEnvironmentWorkGetParams
item, err := client.Beta.Environments.Work.Get(ctx, workID, getParams)
```

Mei should switch those five methods to the work ID.